Glovo in Claude hands the purchase over to Glovo itself. The plugin's Claude marketplace listing explains that once a user is ready to order, Claude takes them directly to the Glovo app or the Glovo website, and the order is completed there. Searching for and refining products happens in the conversation with Claude, while buying happens on Glovo.